**is-this-a-problem on adding an LLM to a workflow**

`is-this-a-problem`, the quick triage skill in the product-legal plugin of Anthropic's claude-for-legal repository, has a sample reply for adding a large language model (LLM) to a workflow. It uses the ⚠️ verdict, meaning the question needs a look, and names that look as an AI governance triage. The AIA it mentions is a step the skill says an AI use case may need.

```
⚠️ Needs an AI governance triage — adding an LLM to this workflow means we need
to check the use case against the registry and confirm an AIA is done before it
ships. Takes a day. Want me to run `/ai-governance-legal:use-case-triage` now?
```